**Q: Our ActiveCampaign emails are landing in spam. Anything in the Claude plugin for that?**

The ActiveCampaign plugin for Claude has a component for this called deliverability-advisor, which diagnoses and fixes email deliverability issues. Deliverability refers to whether sent email reaches recipients' inboxes. The component is meant for cases where a user mentions emails going to spam, high bounce rates, domain authentication (SPF/DKIM/DMARC) or sender reputation problems. Spam placement is the first situation on that list, and questions about bounces, authentication or reputation go to deliverability-advisor as well.